# Questions and Answers: Checking Growth Figures for a Pitch Deck

These answers come from the calculation reference of the pitch-deck skill, part of the Pitch Agent plugin in Anthropic's anthropics/financial-services repository.

**Which growth formulas does it provide?**
There are two: year-over-year (YoY) growth, and a compound annual growth rate (CAGR) derived from a start and an end value over n years.

```
YoY Growth = (Current Year - Prior Year) ÷ Prior Year × 100
CAGR = (End Value ÷ Start Value)^(1/n) - 1
```

**When is a figure checked?**
The verification checklist is run before any calculated value from source data is used. It has formula, input, output and consensus parts.

**What do the formula checks look for?**
They confirm that a growth rate has the correct base year in its denominator and that a projection uses `PV × (1 + r)^n`, which is present value compounded at rate r. They also confirm that multiples are enterprise value (EV) ÷ metric and that percentage shares total roughly 100% where applicable.

**What do the input checks look for?**
Base-year figures must agree with source documents, growth rates must agree with the stated methodology, n must be counted correctly, and currency and units ($bn vs $m) must be consistent.

**How is a verified figure rounded?**
A CAGR typically goes to a whole percent or 0.5%. Markets of $10bn or more round to the nearest $1bn, smaller ones to the nearest $0.5bn or $0.1bn, and size ranges follow the precision of their sources. Market share rounds to the nearest 5% or matches its source. Revenue in $m and multiples take one decimal, so 9.688 becomes 9.7x. All of these are typical conventions that adjust to value magnitude and template style.